Does the work on terms, bucket, and workspaces have to be repeated? A company that delivers Claude to its own customers does it once. That single pass is the organization setup for Enterprise Frontier Safeguards (EFS), which is in beta on Claude Platform, and the matching instructions appear under the title "Set up your organization".